An IT administrator at a training company notices that the video page loads on some office laptops and fails on others. The page pulls Zoom's library from the internet with a script tag.

Some networks and ad blockers can block `source.zoom.us`, the CDN domain for the Zoom Video SDK for Web. For flaky loads, the Zoom plugin's video-sdk/web skill advises allowlisting the domain first. A mirror or self-hosted fallback comes second, and only if it is permitted for the use case and versions can be kept in sync.

When both conditions hold, the file can be downloaded and served locally:

```bash
curl "https://source.zoom.us/videosdk/zoom-video-2.3.12.min.js" -o public/js/zoom-video-sdk.min.js
```

```html
<script src="js/zoom-video-sdk.min.js"></script>
```

This build exports as `WebVideoSDK`, so code reads it with `const ZoomVideo = WebVideoSDK.default;`.